`UserPromptSubmit`, `UserPromptExpansion`, `SessionStart`, and `PostModelSwitch` are Claude Code hook events whose output can reach Claude directly. Hooks are user-defined commands that Claude Code runs when such events fire. If a hook on one of these four events exits with code 0, Claude Code takes the stdout that it treats as plain text and adds it to Claude's context.